**Q: After updating Claude Desktop, it asked me to approve our Vertex project, and when I said no the app just closed. What happened?**

That behavior arrived in Claude Desktop v1.40609.0 (2026-08-27) for third-party (3P) deployments. When `inferenceVertexProjectId` or `inferenceVertexWorkforceUserProject` is delivered by a bootstrap URL that you configured yourself, in Settings or a local configuration file, you must approve the value before it takes effect. Declining quits the app. Because the project ID is required, each such Vertex install prompts once after updating.

No prompt appears for values delivered through device management, or by a bootstrap URL that device management set or that `trustBootstrapDelivery: true` covers. The release also required both keys to match the Google Cloud project format.